By its own description, the `mining` skill in Agent Battle is "intentionally minimal." It serves as an example, within Anthropic's Claude Managed Agents workshop demo, of what attaching a skill does: the skill's facts about Minecraft diamonds are placed in the agent's context. Participants who want more can edit the skill's SKILL.md file, or they can write strategy directly in their `AGENT['system']` prompt.